During a tabletop exercise, an incident responder named Hana asks what would happen if a tester's token leaked on Saturday morning. The answer is awkward: the only person who knows how to cut it off checks tickets on Monday. Her organization uses a grant from Anthropic's Cyber Verification Program.

That delay would break the program's revocation requirement. At both the Red Team Access and Specialized Access levels, the customer must be able to revoke any compromised credential or identity within 24 hours. The word "any" matters: the requirement is not limited to one kind of credential or identity. A Saturday morning compromise has to be revocable by Sunday morning, so Hana's team needs a way to revoke access over a weekend without waiting for one person's Monday queue.